**New to this. What are the moving parts of MCP "code mode", and what does each one do?**

Code mode, or programmatic tool calling, has the model write code that calls MCP tools. It has three components.

The **sandbox** executes the generated code in isolation. It has no direct network access, and its only way out is through generated function stubs that route calls to the host.

The **host** is the broker. It takes each function call, maps it to the right MCP server, executes the tool call and hands the result back to the sandbox.

The **model** sees only what the sandbox returns, usually `console.log` output or a final return value. That lets the model and the client developer control precisely what enters the context window.